Claude Opus 4.7 takes two kinds of input, text and images, and produces one kind of output, text. Its knowledge is described by two dates that coincide: the training data cutoff is January 2026, and the reliable knowledge cutoff is also January 2026. The term "reliable knowledge cutoff" refers to the date through which a model's knowledge is most extensive and reliable.